Setting `safeguards_storage` to `none` is a step that an Admin API workspace response may ask for after a partial save, when you work with customer-owned storage in Enterprise Frontier Safeguards (beta). The field is `safeguardsStorage` in Java and PHP and `SafeguardsStorage` in C# and Go. If the response says some changes might have been saved and others not, read its message. Do the `none` step first if the message calls for it, then send the same request again. Changes that were already saved aren't repeated.